The binder-gauntlet back-tests page, `backtests.md` in Anthropic's anthropics/life-sciences GitHub repository, includes a developability reference panel. It lists ranges of descriptors computed from sequence and structure for 24 public reference proteins, of which 16 are marketed or clinical-stage. The ranges exist so that a dossier of de novo miniprotein designs can be read against them. The page treats a value outside a range as "a prompt to look, not a verdict", noting that outside is the favourable side on several rows, such as less hydrophobic surface or fewer liabilities. It adds that sixteen survivors validate no threshold.